An online furniture shop rewrites its product descriptions every night. A cron job sends thousands of calls to Claude one after another, nobody reads the output until morning, and the monthly bill keeps climbing. The developer wants to stop paying full price for answers that are never needed on the spot.

The Message Batches API on Claude Platform fits this job. It takes ordinary Messages API requests at `POST /v1/messages/batches` and processes them asynchronously, which means the shop submits the work now and collects the answers later. In exchange, the requests cost 50% of standard prices, and that reduction covers all token usage.

With the TypeScript SDK, the nightly job gathers its prompts into one array and submits them through `client.messages.batches.create({ requests: [...] })` in place of the one-by-one loop.